`resource_arn` is a read-only String on each item returned by the `anthropic_beta_bedrock_memory_stores` data source of the public beta Anthropic Terraform provider. It holds the ARN of the memory store itself and is not the ARN of an IAM role. The value never changes. For a store that was created without one, the attribute is null.

```hcl
data "anthropic_beta_bedrock_memory_stores" "example" {}

output "store_arns" {
  value = [for s in data.anthropic_beta_bedrock_memory_stores.example.items : s.resource_arn]
}
```